When hook logic has to run inside the application process and hand back a structured decision, a Claude Agent SDK developer passes a callback function to `query()`; this is a programmatic hook. When the goal is to reuse the shell commands already set up for interactive Claude Code sessions in `settings.json`, the SDK loads them as filesystem hooks, provided the matching source is listed in `settingSources` (TypeScript) or `setting_sources` (Python). Choosing one does not exclude the other, since both kinds operate together in the same session.